A toy designer spots knockoffs of her plush animals in an online shopping listing and assumes her only options are a lawyer's letter or a lawsuit, both slow and costly. She asks her brand manager whether anything quicker exists.

The cease-desist skill in Anthropic's ip-legal plugin (claude-for-legal repository) builds in an answer, which it calls the channel-takedown parallel path. When the accused conduct is on a marketplace, namely Amazon, Etsy, eBay, Alibaba, TikTok Shop, AliExpress, Walmart Marketplace or Shopify-hosted storefronts, it tells Claude to flag the platform's brand-protection or IP-infringement reporting path. The skill describes that path as a faster, cheaper parallel track that requires neither a cease-and-desist (C&D) letter nor litigation. The flag comes in Step 4 of send mode, run with `/ip-legal:cease-desist --send`, when the demand is being identified.